`contact_center:write:region_user:admin` is the OAuth scope listed for the Zoom Contact Center endpoint Assign users to a region. Its read-side counterpart has a different resource name: List a region's users is mapped to `contact_center:read:list_region_users:admin`. Both mappings come from the granular scopes reference in the Zoom plugin, a partner-built Claude plugin in Anthropic's knowledge-work-plugins GitHub repository, which pairs each Zoom API endpoint with its scope.